**Q: How do I see which buckets a customer has registered for Enterprise Frontier Safeguards? I searched the Claude Admin API for "buckets" and found nothing.**

Search for "External Storage" instead, because that is the name the Claude Admin API gives to these buckets. When you use Enterprise Frontier Safeguards (EFS) with a customer-held bucket, you list a customer's registered buckets by sending an authenticated request to this endpoint:

```
GET /v1/organizations/external_storage
```

To see the buckets of particular customers, add the `user_profile_ids[]` filter with their user profile IDs.